Luis made the Google Play images for his chess puzzle app himself, late one night, and something about them feels off. He has time to redo only one this week and cannot tell which deserves it.

A prioritized answer is what the screenshot-audit skill in the AppScreens plugin for Claude is described as giving. It reviews an app's App Store or Google Play screenshots and says which one to fix first, why, and how. The skill is meant for whenever a user wants feedback on their own store screenshots, and the request can be small: the full set, a single screenshot or just a caption all qualify. Luis could submit his whole listing to learn where to spend his limited time, then come back with one reworded caption and ask for feedback on that line alone.